# Customizing the Zoom Meeting SDK Web Component View: Fundamentals

The Zoom plugin is a partner-built Claude plugin for planning, building and debugging Zoom integrations, kept in the GitHub repository anthropics/knowledge-work-plugins. Among its Meeting SDK web references is a document titled "Web Component View: UI Customization and Limitations". It takes up questions that commonly arise about the Zoom Meeting SDK interface: how to hide meeting info, the passcode or the invite URL, how to remove the Participants, Audio, Video or Share buttons, and whether the Meeting SDK UI can be fully customized.

Before any of these can be answered, the reference says, the view type has to be confirmed, since the two web views offer different customization options. Component View comes through npm and is recognizable by `ZoomMtgEmbedded.createClient()`. Client View comes through a CDN and uses calls of the form `ZoomMtg.*`.

For Component View, the entry point for customization is the `customize` object passed to the client's `init` call:

```js
client.init({ customize: { ... } })
```

The option used most often inside that object is `customize.meetingInfo`, which governs what appears in the "meeting info" surfaces. Those surfaces cover the topic, MN, passcode and invite fields, and `customize.meetingInfo` decides which of the fields are shown.

The reference marks one limit on this option as important. The setting controls what the SDK UI displays, and the meeting's underlying security settings stay as they were. Leaving the passcode field out of the display is therefore a change to the interface only.